**`claude setup-token`**

`claude setup-token` is a Claude Code CLI command that generates a long-lived OAuth token intended for CI and scripts. The token is printed to the terminal, and the command does not save it, so the user has to take the value from that output.

```
claude setup-token
```